Aisha is building a mobile app on top of a research agent deployed from the Claude Cookbook's "Hosting your agent" example. Her client code reads fields such as `subtype`, `content` and `total_cost_usd` straight from the streamed events, and she wonders whether she can rely on them once the app ships.

She should not rely on them. The example's HTTP server, `server.py`, streams raw Claude Agent SDK (Python) message types to the caller. That is fine for a cookbook, but it ties every client to the SDK's own message shapes, so an SDK version bump can break them.

A real API should define a stable wire format, meaning a response structure that her team owns and keeps constant. The server then translates SDK messages into that format, and the app depends only on it.